**Briefing: what the rebalance review can see and save in BlackRock Advisor Center**

*Subject.* The portfolio-rebalance-review skill in Anthropic's Claude for Financial Advisors plugin can draw on BlackRock Advisor Center for model portfolios. This briefing covers detection, read access and write limits.

*Detection.* Claude is told to establish that the platform is present from its own tool list, or from a `ToolSearch` by the platform's name. Guessing at an `mcp__blackrock__*` prefix is forbidden. The `ListConnectors` call has one job, which is explaining a gap, and Claude reads `enabledInChat` rather than `connected`.

*Reads.* The skill separates the saved library from the synced book of business. Portfolios and households saved in Advisor Center, whether the advisor built them there or an earlier session did, are readable over MCP (the Model Context Protocol). Accounts synced from the custodian do not appear in those listings. The word "household" also means something different on this platform: it is a grouping of saved portfolios, not the client household that the CRM knows. In practice a saved portfolio can be found by name, while a client household cannot be resolved in Advisor Center.

*Writes.* The skill makes only two. The first is the saved portfolio that Step 2b builds so the platform's analytics have something to read. The second is the proposed book that Step 4b saves when the advisor asks to compare current holdings against proposed ones. Neither is saved without the advisor's agreement. Saving a standalone portfolio is out of scope, as is every proposal or model write, so Claude never offers to build a proposal, save a model, or change anything an advisor would deliver to a client.